Ownership explains why the API key exception in the Claude Console unlocks more for some keys than for others. A personal key or service account key has a linked account. One key type has neither a user nor a service account behind it, and for that reason several sensitive Admin API actions, the `data_controls` requests among them, remain closed to it after an admin enables **Allow API keys to perform sensitive actions**. That key type is the Console Admin API key.